**Q: I've built plenty of download jobs, and I suspect a Zoom recording's download link can answer with a redirect instead of the file. Should my downloader be ready for that?**

It should. The recording pipeline example in the Zoom plugin, found under `partner-built/zoom-plugin` in Anthropic's `knowledge-work-plugins` repository, lists "Not handling redirect responses from `download_url`" as a common pitfall when downloading Zoom cloud recordings. Here `download_url` is the link used to download a recording file, and a redirect response is a reply that points the client to another address. The example lists a second, separate pitfall for the same link: following `download_url` without attaching a bearer token. A downloader built along the example's lines therefore sends authenticated requests and also handles redirects.